Priya runs a two-person agency that builds WordPress sites. One client needs a brand-new plugin, another has an old theme repo that needs tidying, and a third wants a finished plugin listed publicly. She wonders whether one tool for Claude covers all three jobs.

WP Repo Standard, a plugin listed in the Claude marketplace, has a command for each case. To begin a new WordPress plugin from wordpress-plugin-boilerplate, she uses `/wp-repo-standard:new`. To raise an existing plugin or theme repo to that boilerplate's standard, she uses `/wp-repo-standard:adopt`. To get a plugin through WordPress.org review, she uses `/wp-repo-standard:submit`.

```
/wp-repo-standard:new
/wp-repo-standard:adopt
/wp-repo-standard:submit
```

The choice depends on where the project stands: not yet started, already in a repo, or ready for review. Priya adds the plugin through the "Add to Claude" link on its marketplace page.